`AnthropicGoogleCloud` is the Python SDK client for Claude Models on Google Cloud (Anthropic managed):

```python
from anthropic import AnthropicGoogleCloud

client = AnthropicGoogleCloud()
```

A move to Claude Models on Google Cloud (Google managed) replaces that import and that constructor call with the following:

```python
from anthropic import AnthropicVertex

project_id = "MY_PROJECT_ID"
region = "global"

client = AnthropicVertex(project_id=project_id, region=region)
```

Write your own project ID where `MY_PROJECT_ID` stands. The value `"global"` picks the global endpoint, one of three endpoint types on the Google managed offering.